A university student building a Windows study-group app already has a Zoom meeting running inside it. She now wants to control sound, messages and cameras, but she cannot tell where those abilities come from.

In the Zoom Windows Meeting SDK, each feature is operated through a controller object, and getting it is step 1 of the 3-step pattern in the Zoom plugin's architecture guide (Anthropic's knowledge-work-plugins repository). The controller comes from the meeting service, an `IMeetingService`, through a call shaped like `meetingService->Get[Feature]Controller()`. The guide labels this step the singleton pattern.

```cpp
IMeetingAudioController* audioCtrl = meetingService->GetMeetingAudioController();
IMeetingChatController* chatCtrl = meetingService->GetMeetingChatController();
IMeetingVideoController* videoCtrl = meetingService->GetMeetingVideoController();
```

Those three pointers cover her audio, chat and video needs. The remaining steps are to implement each feature's event listener, register it, and call the controller's methods.